Giving a Python application live web lookups through the Claude Messages API takes one extra argument on `client.messages.create`. Each request that should be able to search carries its own tool entry, because the choice is made per request. Below, `claude-opus-5-6` receives a weather question and may run at most five searches during the turn. The entry that makes this possible is the `web_search` tool in `tools`, and the cap comes from `max_uses`.

```python
client = anthropic.Anthropic()

response = client.messages.create(
    model="claude-opus-5-6",
    max_tokens=4096,
    messages=[{"role": "user", "content": "What's the weather in NYC?"}],
    tools=[{"type": "web_search_20250305", "name": "web_search", "max_uses": 5}],
)
```